**How many times does turn one get sent?**

Forty times, if an agentic Claude task runs for 40 turns. By default each request carries the whole growing conversation, including the system prompt, the tool definitions and everything said so far. That accumulation is why task cost tracks approximately the square of the number of turns. The remedy leaves the repetition in place and changes its price: with prompt caching on the Claude API, context that is sent again is billed at one tenth or less and is handled more quickly.